"Give AI the context and goals it needs" is a section of the Claude Academy course AI Fluency for Scientists (beta). It teaches that AIs tend to give generic answers unless they have context about the user's work. The section shows what an AI needs to know to be helpful and how to make that context persist between sessions. Learners end it with an AI that already knows their research, methods and goals, plus five experiments to try.